**Q: I've been designing for fifteen years and I know good work when I see it. Surely I can bring in AI and trust my gut without writing anything down?**

The Claude Academy course "AI Fluency for Creative Work" takes the opposite position, on two counts. AI cannot serve a creative practice that you have not described, so an unspoken way of working leaves it with nothing to serve. You also cannot evaluate output against standards that you have not made explicit. The course's Description and Discernment lesson addresses both gaps: you put into words what you make, how you make it, and how you work, and then you convert those descriptions into explicit standards that apply to your work or to an AI's.